A nonprofit's volunteer developer wants to speed up a grant-writing helper built on the Claude API. Timing the helper means making billed calls, and he fears that an open-ended experiment will drain a small account.

Under `/claude-api latency-optimize`, the claude-api skill's workflow for cutting time per completed task, nothing billed runs without a yes. He can avoid approving runs one by one by naming a budget:

```
/claude-api latency-optimize find what you can, budget $20
```

That budget covers every run inside it and nothing beyond it. Going further takes another yes.

The work may lead to a sibling workflow, such as `cost-optimize` for spend or `build-eval`. Agreeing to a sibling only starts it. The sibling's sign-offs and billed runs keep their own approvals, so he will be asked again before it spends.